A game studio exposes its build-status tools to Claude through a tunnel running on one Linux host with Docker Compose. About three months after installation, requests start failing, although the connect token was issued for 365 days.

The credential to check is the server certificate. In an MCP tunnel for Claude Enterprise, this certificate identifies the studio's proxy to Anthropic. When the setup component of the tunnel stack creates it, the certificate is valid for 90 days, and requests fail after it expires.

Who arranges renewal depends on the deployment method. A Helm install has it covered, because the chart schedules renewal. A Docker Compose install does not: the operator has to schedule renewal. The studio uses Docker Compose, so scheduling renewal ahead of the 90-day expiry is its own job.